**What do I need to `composer require` to use Claude in PHP?**

*Just the one Anthropic package, or something else too?*

The install command brings in two packages, the Anthropic PHP SDK and Guzzle version 7:

```bash
composer require "anthropic-ai/sdk" "guzzlehttp/guzzle:^7"
```

After loading Composer's autoloader, import `Anthropic\Client` and `Anthropic\Messages\Model`. The `create` call takes named arguments, with the token limit spelled `maxTokens` and Claude Opus 5.6 chosen through `Model::CLAUDE_OPUS_5_6`:

```php
<?php

require 'vendor/autoload.php';

use Anthropic\Client;
use Anthropic\Messages\Model;

$client = new Client();
$message = $client->messages->create(
    model: Model::CLAUDE_OPUS_5_6,
    maxTokens: 1024,
    messages: [['role' => 'user', 'content' => 'Draft a product tagline for a bakery']],
);
print_r($message->content);
```

You will find Claude Opus 5.6's answer in `$message->content`.